The Claude Android app offers multilingual processing, which Anthropic describes as real-time language translation. Anthropic gives two purposes for the feature: helping users communicate, and translating aspects of the world around them. It appeared in the feature list of the July 16, 2024 announcement, when the app launched with access to Claude 3.5 Sonnet. Translating menus while traveling is one use Anthropic suggested for the app.